**Case study: the admin token that could not say hello**

Tomas wanted to reach the Claude API's organization-administration endpoints from the `ant` CLI. Those need the privileged OAuth scope `org:admin`, so he ran:

```sh
ant auth login --profile admin --scope "org:admin"
```

His next attempt to send a message to Claude failed, for two combined reasons. First, `--scope` swaps out the scopes a login would normally request, leaving a token with `org:admin` only, and such a token cannot call Claude. Second, a login that names a profile makes it active, so his ordinary commands now ran on `admin`.

He considered editing the profile's `scope` key with `ant profile set`. That key is editable, but the new value applies only after another `ant auth login`.

He also considered the flag available in `ant` 1.39.0 and later:

```sh
ant auth login --profile admin --admin --base-url https://api.anthropic.com
```

Normally `--admin` adds `org:admin` to what the login already requests, which keeps other commands working, provided the user's role has the scope. Tomas had hit the exception, because his `admin` profile already stored `org:admin` alone.

Inference belongs on an unprivileged profile anyway, so he moved back to one:

```sh
ant profile list
ant profile activate default
```

Running the list command before the login would have shown his previous active profile with a `*`. When none is marked, or the privileged one is, any other listed profile is the one to activate. `env -u ANTHROPIC_BASE_URL ant auth logout --all` removes every profile and credential, and it is reserved for the case where no other profile exists.